**We sell a product whose customers use Claude through Claude in Microsoft Foundry. I assume I just enter our Azure subscription ID in the Verification Portal like everyone else?**

No, your situation is an exception to the self-service steps. When your own customers use Claude through your product on Claude in Microsoft Foundry, you should not link the Azure subscription yourself in Anthropic's Verification Portal (portal.anthropic.com). Your Anthropic account team handles it, and what they link is your Foundry organization. Get in touch with them before you enter anything, since a linked cloud account is one you can't unlink on your own afterward.